`DECISION | LABEL | REASON` was the template in the cheapest of three final-answer instructions that Anthropic tested in August 2026 on a 20-issue triage job with Claude Sonnet 5. It gives DECISION three permitted values, draws LABEL from a fixed list, keeps REASON to one clause under 15 words, and forbids any trailing text:

```text
4. Finish with exactly one line in this form: DECISION | LABEL | REASON where DECISION is one of: triage-now, needs-info, close-duplicate; LABEL is one of: bug-confirmed, needs-more-info, duplicate-candidate, feature-request, upstream-issue, perf, ui-polish; REASON is one clause under 15 words. Output nothing after that line.
```